**Beckett: questions and answers about a Claude marketplace plugin**

*What is Beckett, and where is it listed?*
Beckett is a plugin that appears in the Claude marketplace. Its page is claude.com/marketplace/plugins/beckett.

*What does it offer?*
The first item in Beckett's listing is notes, which it describes as organizing themselves. For food and shopping, the plugin has grocery lists, recipes and meal plans. For time and commitments, it has a calendar, tasks and reminders, and birthdays. Watchlists and habits complete the set.

*Can Claude only look things up in Beckett, or can it also change them?*
According to Beckett's listing, Claude can do both. It can find information kept in Beckett, and it can update that information.

*Is that ability limited to notes?*
No. The listing says that Claude can find and update "any of it," a phrase that follows the full list of contents. A meal plan, a watchlist, a task or a habit is covered in the same way as a note.

*How does a user begin?*
The user selects Connect, which is on the plugin's Connectors tab, and then signs in.

*Does a user need an account beforehand?*
An existing account is not required at the outset. After selecting Connect, a user can either sign in or create an account.